A student in a coding bootcamp has a final project that signs users in to Zoom and then calls Zoom's API. It broke the night before the presentation, and he has no time to read all of Zoom's documentation to find the relevant part.

The partner-built Zoom plugin for Claude, in the repository anthropics/knowledge-work-plugins, aims to route into the right Zoom references "without making the user read the whole doc tree first." Its debug-zoom-integration skill lists seven reference areas to route to while debugging:

- oauth
- rest-api
- webhooks
- meeting-sdk
- video-sdk
- rtms
- zoom-mcp

For the student's project, the names that match his two steps are oauth for the sign-in and rest-api for the API call. The remaining five, webhooks, meeting-sdk, video-sdk, rtms and zoom-mcp, complete the set of references that the skill can route to for a failing integration.